**Connectors setting in Claude for Government**

**Connectors** is a setting in the Integrations category of the Claude for Government admin portal's **Config** page. It defines the connectors that let Claude reach the agency's systems. An administrator defines each connector a single time and then applies it to the products of their choice. The setting applies to all products, and the default is none, so no connectors exist there until someone adds them.